`client.beta.dreams.create`, the Python SDK call that starts a dream in Claude Managed Agents, falls under the default rate limits while dreams remain in research preview. A dream is an asynchronous job that builds a reorganized memory store from an existing store and past session transcripts. If the default limits on dream creation are too low for a workload, the way to ask for higher ones is to contact support at https://support.claude.com.